**How do I turn on extended thinking for a Managed Agents session and show the reasoning text in my app's sidebar?**

The first half needs no work, because extended thinking is on by default in Claude Managed Agents sessions. The second half is not possible with the thinking events. A session's event stream includes `agent.thinking` events, but they only signal that thinking is progressing. They carry no thinking content, so there is no reasoning text in them to render.

What your sidebar can do is use those events to drive a status indicator, such as a "thinking" label that appears when an `agent.thinking` event arrives. An event of this type with no text in it is behaving as designed and does not point to a bug in your parser.